**The single point of contact with a business's systems in commerce-agents**

An agent built on anthropics/commerce-agents touches a business's systems through exactly one class per role, and no other code reaches them. Data coming back through that class is fenced first, and only then does the model read it. The deployment writes the class itself by implementing an abstract interface from the repository: `MerchantBackend` when the agent serves a merchant, and `StorefrontBackend` when it is a shopping agent.